**MCP Apps support: what goes in client capabilities?**

Declare the MCP Apps (UI) extension under `extensions` in `ClientCapabilities`, the object that describes what a client supports. In Model Context Protocol (MCP) version 2026-07-28, the extension identifier is `io.modelcontextprotocol/ui`, and a client declaring MIME type support lists the type in a `mimeTypes` array in the extension's settings object:

```json
{
  "extensions": {
    "io.modelcontextprotocol/ui": {
      "mimeTypes": ["text/html;profile=mcp-app"]
    }
  }
}
```

The MIME type string is `text/html;profile=mcp-app`, including the `profile` part. MCP Apps isn't a top-level field of `ClientCapabilities`. It follows the general pattern for optional extensions, where the key is a prefixed identifier and the value holds that extension's settings.